Last quarter a fact-checker caught a report whose revenue differed between a table and a paragraph, and whose market shares added up to 103%. He wants to see what Claude is asked to verify before he receives the next one.

The quality checklist in Task 5 of the initiating-coverage skill, from Anthropic's anthropics/financial-services repository, covers both problems. All numbers must match the financial model exactly, revenue figures must be consistent across tables and text, and the price target must match the valuation analysis. Growth rates must be calculated correctly, and percentages must sum to 100% where applicable. On citations, every figure and table needs a source line, and Claude is told to test 5-10 random hyperlinks to verify that they work.